Will Siegelin, a Product Manager at Zoom, spoke in Anthropic's case study about Zoom's federated approach, its use of Claude together with other large language models (LLMs). He said partnering with Anthropic and other LLMs "has allowed us to keep rapidly innovating and respond to customer requests for new features quickly." He also said that deploying Claude models "allows us to offer more enterprise-grade AI capabilities while meeting our largest customers' high standards for intelligence, reliability and security."